A finance analyst at a hotel group is asked to gather published numbers on how much work AI can remove from hiring hourly staff. Anthropic's case study on Fountain, a frontline workforce management platform built on Claude, reports three figures he can cite. Manual screening effort fell by 50%. Onboarding workflows saw time savings of 30–40%. Candidate conversion rates increased 2x with AI-enabled workflows. On the screening side, the study explains the mechanism: Claude powers automated candidate screening that reviews applications, matches criteria and routes candidates based on fit. In his spreadsheet, the analyst labels each figure as a result reported in Anthropic's Fountain case study, and he keeps the onboarding number as a range, since it is given as 30–40%.